`speed: "fast"` on `claude-opus-4-8` was given an end date when Anthropic deprecated fast mode for Claude Opus 4.8 on October 30, 2026. Removal was set for November 30, 2026, and requests to that model with that setting would return an error afterward. The migration target for developers who wanted to continue with fast mode was Claude Opus 5.5.